A policy author sees the solver come back without a clear yes or no and hopes that "no violation found" is good enough to proceed. In openshell-policy, the reference in anthropics/claude-quickstarts, it is not. The reference uses NVIDIA OpenShell's prover, `openshell-prover`, to show that a sandbox policy allows nothing beyond the ceiling, the signed file stating the most network access a kind of agent may ever hold.

Only one result passes a proof: `within_boundary`. The other five all fail:

- `exceeds_boundary`
- `unsupported`
- `inconclusive`
- `invalid_input`
- `error`

An undecided or broken proof therefore fails, just as a proved violation does. There is one further condition: the exit code must agree with the result.